The competitive-analysis skill, in the Market Researcher plugin of Anthropic's financial-services repository, ends its quality checklist by telling Claude to run standard visual verification checks on every slide of the deck. The skill gives a reason: this step catches overlaps, overflow and low-contrast text, problems that don't show up when Claude is reading back the XML of the slides. The instruction covers every slide, with no sampling.